**Q: I set `API_FORCE_IDLE_TIMEOUT=0` so Claude Code would tolerate long pauses, but quiet streams still get aborted. What did I miss?**

That variable controls only one of Claude Code's timers: the body idle timeout, which aborts when no bytes arrive and defaults to 5 minutes. Setting `API_FORCE_IDLE_TIMEOUT` to `0` turns it off, and `1` turns it on for every provider.

The two streaming watchdogs, event-level (no response events parse) and byte-level (no bytes arrive on the wire), run independently of it. To let a stream pause longer than their thresholds, raise or disable them as well. This keeps the body idle timeout off and raises both watchdogs to 20 minutes:

```bash
export API_FORCE_IDLE_TIMEOUT=0
export CLAUDE_STREAM_IDLE_TIMEOUT_MS=1200000
```

To disable them instead, set `CLAUDE_ENABLE_STREAM_WATCHDOG` and `CLAUDE_ENABLE_BYTE_WATCHDOG` to `0`.